A marathon-coaching app can't start its training-plan agent, and the error names a model that the developer doesn't remember choosing. He suspects the advisor and changes its model, but the 400 returns.

The advisor was never the problem. When you create a Claude Managed Agents session with async tools (beta, header `managed-agents-2026-04-01`), the API leaves the advisor's model unchecked. It does check the agent's model once any configuration overrides are applied, plus the model of every predefined agent that the agent lists, including one that the session would never start.

The message containing `does not support async tools` (code `async_tools_unsupported`) names the offending model. Look for it in the overrides and in the listed agents, such as a seldom-used nutrition helper. Then switch to a model that supports async tools, or omit `async_tools`.